A greeting-card shop shows verses appearing word by word, then estimates the size of each reply by counting characters. The owner believes that exact numbers would require giving up the live display.

In the Claude TypeScript SDK, one request provides both. The object returned by `client.messages.stream({...})` is iterated with `for await` to display the events. Once the loop ends, `await stream.finalMessage()` returns the complete message, and its `usage.output_tokens` field is the output token count:

```typescript
const stream = client.messages.stream({
  model: "claude-opus-5-6",
  max_tokens: 64000,
  messages: [{ role: "user", content: "Write a retirement card verse" }],
});

for await (const event of stream) {
  if (event.type === "content_block_delta" && event.delta.type === "text_delta") {
    process.stdout.write(event.delta.text);
  }
}

const finalMessage = await stream.finalMessage();
console.log(`Tokens used: ${finalMessage.usage.output_tokens}`);
```

The character-based estimate can be removed. The shop also has the full `Anthropic.Message` object, so it need not rebuild the verse from fragments before sending it to print.